**The Worktree option for local Claude Code project threads**

**Worktree** is a folder option on the **Allow Claude to work in a folder on your computer** card in Claude Code Projects (public beta). Turning it on gives the thread its own git worktree instead of the folder itself, and it applies when the folder is a git repository. It addresses a specific risk: two threads working in one folder at the same time can overwrite each other's changes. Turn it on in the folder's options before you click **Allow once**.